QA engineers at a banking-app vendor browse their test agent's runs from a small terminal tool. Pressing "b" for back is slow, because the tool starts again at page one and walks forward until it reaches the page before the current one. The runs are Claude Managed Agents sessions.

Backward pagination removes the rewalk. On June 30, 2026, the session list endpoint began returning a `prev_page` cursor alongside the existing `next_page` cursor. A cursor is a value from one response that points to a neighboring page of results. To return to the previous page, the tool sends the `prev_page` value as the `page` parameter:

```
GET /v1/sessions?page={prev_page}
```

The "b" key then costs one request: read `prev_page` from the response on screen, pass it as `page`, and show the sessions that come back.